Someone who wants to set up LinkedIn advertising, keep it running and review its reports from within Claude can find a plugin for that purpose in the Claude marketplace. The opening line of its listing reads "Create, manage and report on LinkedIn Ads in Claude." The plugin carrying that description comes from Markifact and is named LinkedIn Ads by Markifact.